Each quarter, the platform lead at an online-auction site opens the Claude Console by hand to audit where Claude traces are going, retire stale targets and attach newly launched workspaces. All of that can be scripted. A telemetry destination tells the Claude API which OTLP endpoint receives its OpenTelemetry spans, and the telemetry destinations API, part of Claude's Admin API, covers more than creation. Its other methods list destinations, test them, change them and delete them, and they can add or remove a single workspace. An audit script can list what exists, test each destination, delete retired ones and attach a new workspace. For changes on the Claude API, use an admin CLI sign-in or an `org:admin` token for a service account with the admin role, because a Console Admin API key is always refused.